**Can we move an EFS bucket to a different Anthropic organization later?**

*We have two Anthropic organizations. My plan is to try the S3 bucket in one and reuse it in the other afterward. At what point does it become committed?*

Drop the reuse plan. With customer-owned storage in Enterprise Frontier Safeguards (beta), the first use ties the bucket, its name, its key, and its roles to that organization. Consider the tie permanent, and don't count on a second Anthropic organization using any of those four for customer-owned storage.

First use happens when you select the bucket for a workspace and save, or when you create a workspace with it. Through the Admin API, it is the first attach request that succeeds. Confirm that you're in the intended organization before any of those actions.